`"amount": "2500"` in a Claude Managed Agents (beta) session budget means $25.00, because the amount is counted in cents and written as a string. It sits in `max_list_cost` next to `"currency": "USD"`, inside a budget of type `limit`. On a multiagent session the cap covers workflow runs too. With the Python SDK, for an existing `agent` and environment `env`:

```python
session = client.beta.sessions.create(
    agent=agent.id, environment_id=env.id, async_tools={"type": "enabled"},
    budget={"type": "limit", "max_list_cost": {"amount": "2500", "currency": "USD"}},
)
```